Two things went wrong at Marcus's site this week: one participant came in a few days outside the scheduled window, and another received the wrong dose. As site investigator, he needs to know which is serious. Anthropic's clinical-trial-protocol skill, in its life-sciences repository, sorts protocol deviations, meaning departures from the protocol, into two classes. A major deviation affects participant safety, rights or welfare, or it affects data integrity or study results. The skill's examples are enrolling an ineligible participant, administering the wrong dose, failing to obtain informed consent, and failing to report a serious adverse event (SAE). A minor deviation affects neither safety, rights nor data integrity; examples are a visit outside its window, if clinically acceptable, and a minor documentation error. Under this scheme the wrong dose is major, and the off-window visit is minor provided it was clinically acceptable.